Printing one line per result, with a start time, a workspace ID and a token total, takes only a plain loop in Python. Request Claude Platform usage grouped by `workspace_id`, iterate over the returned value directly, and read `starting_at`, `group.workspace_id` and `usage.total_tokens` from each row. The rows come from the Usage and Cost Analytics API through the Anthropic SDK's beta-namespace method `client.beta.organization.analytics.usage.list`.

```python
import anthropic

client = anthropic.Anthropic()

rows = client.beta.organization.analytics.usage.list(
    group_by=["workspace_id"],
    workspace_ids=["wrkspc_01JwQvzr7rXLA5AGx3HKfFUJ"],
    time_bucket_width="1d",
    starting_at="2026-09-02T00:00:00Z",
    ending_at="2026-09-05T00:00:00Z",
)

for row in rows:
    print(f"{row.starting_at} {row.group.workspace_id}: {row.usage.total_tokens}")
```